A Managed Agents deployment in the beta Claude API can end up with `status` set to `paused` in two ways. The caller may have invoked the pause endpoint, which is recorded as `manual`. Alternatively, a scheduled fire may have produced a failed run with an error that pauses the deployment automatically, which is recorded as `error` together with the run's error, for example `environment_archived_error` after the deployment's environment was archived. The field that tells these cases apart is `paused_reason`, and it stays null whenever the deployment is not paused.

```json
"paused_reason": {"type": "manual"}
```